Before a plugin file is sent, it is now examined for secret keys, and the user is asked for a go-ahead if one may be inside. The trigger is the possibility of a key, so a prompt doesn't require certainty. The Claude Code 2.1.323 changelog records this behavior for two places: Cowork tasks and chats on claude.ai.